**Q: I don't have an Anthropic API key yet. I assume that means I can't even test whether the Python MCP tutorial client connects to my server?**

You can test it now. In the Model Context Protocol (MCP) tutorial on building a Python client, the `MCPClient` class holds three things: the connection to the server, the list of tools, and the conversation. The Anthropic client, which is the part that talks to Claude, is created only when it is first needed. The MCP connection therefore works without a key.

If `ANTHROPIC_API_KEY` is missing, the client still connects and lists the server's tools. It then prints a reminder to set the key and exits without starting the chat. You need the key once you want to query those tools with Claude.